Counting on the server to reject a repeated version number, a language-learning app's build pipeline uploaded the same Claude plugin release twice. Both uploads went through.

The Claude Enterprise Plugins API never refuses an upload because of its declared `version`, and the `manifest_version` field it returns is not unique. A duplicate check has to live in the pipeline.

`manifest_version` is the declared `version` minus one leading `v` or `V`, so `"v1.4.0"` reads `"1.4.0"`. It is `null` in these cases:

- No version is declared, or it was not recorded.
- What remains does not start with a digit, as with `"latest"`.
- It has more than 64 characters.
- It has characters other than ASCII letters, digits, `.`, `+`, and `-`.

To identify a build, the pipeline can store the version's `pluginver_` ID.